Running virtual town halls, Kwame wants his host tool to flag the particular attendee whose network is struggling as it happens. The Zoom plugin for Claude shows how in the `QualityMonitor` class of its Windows Meeting SDK guide, which overrides the real-time callback `onUserNetworkStatusChanged`. The callback receives `type` (audio, video or share), `level` (the quality), `userId` (which user) and `uplink` (`true` for sending, `false` for receiving).

```cpp
void onUserNetworkStatusChanged(
    MeetingComponentType type,
    ConnectionQuality level,
    unsigned int userId,
    bool uplink
) override {
    if (level <= Conn_Quality_Bad) {
        std::cout << "[ALERT] Poor network quality for user " << userId << std::endl;
        // Could trigger UI notification here
    }
}
```

When `level <= Conn_Quality_Bad`, the override logs an alert naming that `userId`. As written it only prints to the console. The comment marks the spot where Kwame could trigger a UI notification for the host.